**`container` can hold a custom skill and an Anthropic skill together**

The `container` parameter of `client.beta.messages.create` in the Anthropic Python SDK takes a `skills` list, and that list can mix a skill you uploaded with one that Anthropic pre-built. The Claude Cookbook custom skills tutorial (October 15, 2025) shows the pattern with a brand guidelines skill, whose ID was saved as `brand_skill_id` at upload, and Anthropic's PowerPoint skill, `pptx`:

```python
container={
    "skills": [
        {"type": "custom", "skill_id": brand_skill_id, "version": "latest"},
        {"type": "anthropic", "skill_id": "pptx", "version": "latest"},
    ]
}
```